Lena is testing a dashboard that watches a Model Context Protocol (MCP) server for changes. After she asks the server to keep her informed, one message arrives and the connection then sits open in silence. Her test waits for the HTTP response to finish and hangs.

This is the expected shape of a `subscriptions/listen` stream on the Streamable HTTP transport, revision 2026-07-28. The first message the server sends on the Server-Sent Events (SSE) stream is `notifications/subscriptions/acknowledged`. After that the stream stays open, delivering change notifications such as `notifications/tools/list_changed` if the client opted in to them. It lasts until one side, client or server, closes it.

Lena's test should read events as they come, check that the acknowledgment is first, and close the stream itself when done. Her dashboard should also be ready for the server to close it.